**VS Code sign-in screen for Claude Code says "The last request was refused". Should I just sign in again?**

The step for this message is to select **Cancel** on the sign-in screen. After that, go to the conversation and read the error displayed there.

That conversation error is the one to look up. The Claude Code error reference, which lists runtime error messages along with what each means and how to recover, has a table that matches each message to a fix or to a page with more detail. Find the conversation's error in that table and follow what it says.

To recap the order when Claude Code in VS Code shows `The last request was refused`: select **Cancel** first, then look up the conversation's error.